Hana edits a technology newsletter, and her colleague's research bot hands her summaries she cannot check, so she spends an hour hunting for where each claim came from. The bot is built on the Claude Agent SDK for Python, and the remedy belongs in its standing instructions: the `system_prompt` option of `ClaudeAgentOptions`. Citation requirements placed there make the research output verifiable.

The Claude Cookbook's research agent sets three rules: include source URLs, write them as markdown links, and collect them under a final "Sources:" heading.

```python
from claude_agent_sdk import ClaudeAgentOptions

RESEARCH_SYSTEM_PROMPT = """You are a research agent specialized in AI.
When providing research findings:
- Always include source URLs as citations
- Format citations as markdown links: [Source Title](URL)
- Group sources in a "Sources:" section at the end of your response"""

options = ClaudeAgentOptions(
    model="claude-opus-5-5",
    system_prompt=RESEARCH_SYSTEM_PROMPT,
    allowed_tools=["WebSearch"],
    setting_sources=[],
)
```

These options are passed to `ClaudeSDKClient`, the SDK's multi-turn client.